**Briefing: what Claude adoption did to work inside JAKALA**

**Context.** JAKALA, a data and AI company headquartered in Milan, runs Claude on two tracks. Claude Enterprise is deployed to more than 3,000 employees, and a network of production agents built on the Claude Agent SDK works on client accounts alongside human teams, an arrangement known as the hybrid agent model. The findings below come from Anthropic's case study of the company.

**Who uses it most.** Directors and partners, not junior staff, turned out to be the heaviest Claude users. The explanation given is that the agents were absorbing the assembly work, so value concentrated in client strategy, advisory, and direction, where senior expertise has the most impact.

**Where senior time went.** On hybrid-model accounts, strategic and advisory work took over roughly 70 percent of the senior time previously spent on data assembly, reporting, and status documentation.

**Productivity.** JAKALA puts the gain in overall team productivity at about 30 percent.

**Staff attitudes.** Some teams feared automation at first. According to Amedeo Guffanti, Global Managing Director of the Activation Business Line, those teams became its strongest advocates "once they saw the shift in repetitive work translating into more interesting assignments, not fewer assignments."

**Leadership's assessment.** Marco Di Dio Roccazzella, who is Global Managing Director of the Data and AI Business Line, summed up the status this way: "AI at JAKALA is not a pilot anymore. It is the default operating mode of the company."